Building with Claude Managed Agents has a two-pronged payoff, according to its product manager, Jess Yan, who calls it her biggest unlock. First, being able to build against her own product easily raises the ceiling on what she can imagine shipping next. Second, once the product is live, the same development skill lets her automate the long tail of operational work that used to stall in her backlog. She makes the claim in "Product development in the agentic era."